**Q: Third workspace, third time the Console has shown me a mandatory health-information checkbox for Enterprise Frontier Safeguards. Is it failing to remember my answer?**

It's working as intended. The checkbox about protected health information (PHI) is required each time you turn on Enterprise Frontier Safeguards (EFS, in beta) for a workspace, so you'll meet it on the fourth one as well.

On Claude Models on Google Cloud (Anthropic managed), the Claude Console shows it to an organization that already has EFS access and holds two things together: a Business Associate Agreement (BAA) with Anthropic and a Legacy Zero Data Retention (ZDR) arrangement. EFS isn't covered under your BAA, so don't send PHI to a workspace that uses it.